An architect who runs a six-person studio on Xero asks for last quarter's profit, who is late paying her, and which bills she owes. Her business year does not match the calendar, and she wants the periods to follow it.

The report-builder skill in Anthropic's Small Business plugin maps each request to a Xero tool. Revenue, expenses and net income by period come from `get_profit_and_loss`. AR aging (money customers owe, grouped by lateness) comes from `get_aged_receivables`, and AP (what the business owes) comes from `get_bills`. The receivables call follows the same aging-constraint rules as QuickBooks: narrow it with a top-N cap, a minimum days overdue and a minimum amount. Xero's organisation record supplies the base currency and the financial year, so "last quarter" resolves against the studio's own year end.